"Building Effective Human Agent Teams (Beta)" teaches learners to tell two kinds of AI apart by what each can do: a multiplayer agent and a traditional chatbot. Multiplayer AI, the theme of this Claude Academy course, looks like building a team that includes both humans and agents. Distinguishing the capabilities of the agent from those of the chatbot is one of the abilities a learner should have on completing the course.